Lena knows that a teammate ran a remote session with permissions bypassed, yet her report shows `auto` beside the tool requests sent to that teammate's computer. She suspects her export script is mixing up sessions.

The script is probably fine. She is reading `caller_permission_mode` from the Compliance API's "Retrieve remote session messages" endpoint (`GET /v1/compliance/apps/sessions/remote/{claude_remote_session_id}/messages`). The field belongs to Control blocks (`type: "control"`) with `subtype` `remote_tool_call`, which record a request that the server sent to the user's computer. It holds the permission mode that the server sent with that request, for example `default`, `plan` or `acceptEdits`, and this can differ from the session's own mode. A session that bypasses permissions shows `auto` or a stricter mode.

Lena should label the column as the request's mode. It is null when the server sent the request as the session wrote it.